**Q: For Claude Tag's Get Bundle Target, the "target" is my Slack channel, so I pass the Slack channel ID as `target_id`, right?**

No. `target_id` is never the identifier of the Slack channel or the Slack workspace. In this beta Claude API endpoint, `target_id` is a string path parameter holding the identifier of the Bundle Target itself, meaning the record of one Bundle attached to one channel or workspace. That identifier starts with `btgt_`, so check for the prefix before you build the URL `/v1/organizations/claude_tag/bundles/{bundle_id}/targets/{target_id}`. To get the correct value, take it from the response of Attach Bundle or List Bundle Targets.